**Worked example: a sales email under brand-voice-enforcement**

Suppose that a sales rep uses the Brand Voice plugin, Tribe AI's plugin for Claude Cowork, with brand guidelines already loaded. The rep asks for a short email to a senior buyer at an early-stage company and wants it to include a term that the guidelines prohibit. The case is hypothetical; the steps are the ones that the plugin's brand-voice-enforcement skill prescribes.

*Before writing.* The skill has Claude identify four things. The content type is an email, as opposed to a presentation, proposal, social post or message. The target audience is described by role, seniority, industry and company stage. The key messages are whichever message pillars apply. Specific requirements cover length, format and tone overrides, and here the rep asked for brevity.

*Setting tone.* Claude is to consult the tone-by-context matrix in the guidelines and set three dimensions: formality (how formal or casual), energy (how much urgency or enthusiasm) and technical depth (how detailed or accessible).

*Handling the prohibited term.* The request conflicts with the guidelines, so the skill calls for a clear explanation of the conflict, a recommendation and three options: follow the guidelines strictly, adapt for context, or override. The skill's default is to adapt the guidelines and explain the tradeoff.

*After the draft.* Claude is told to highlight briefly which brand guidelines were applied, explain the key voice and tone decisions, note any place where the guidelines were adapted for context, and offer to refine the email based on the rep's feedback.